**ZDR status of context editing**

Zero data retention (ZDR) eligibility extends to context editing, the beta Claude Platform feature enabled by the `context-management-2025-06-27` header. The eligibility comes with a condition: restrictions apply to Covered Models. The edits themselves, both tool use clearing and thinking clearing, are applied in real time as the API handles the request.